Get Invite is an endpoint of the Claude API, listed among the beta organization endpoints. Its route is `GET /v1/organizations/invites/{invite_id}`, and its job is to retrieve one organization invite by that invite's ID. Each request names exactly one invite in the URL path, and the response describes that invite.

```
GET /v1/organizations/invites/{invite_id}
```